Flagging too many trademark conflicts can be undone, because an attorney trims the list during review; that makes it a two-way door. Missing a conflict is a one-way door, with a logo already on trucks, a product launched or a TM application filed over a hidden problem. This reasoning is why Claude is told to err toward over-calling by the `clearance` skill in the `ip-legal` plugin of Anthropic's anthropics/claude-for-legal repository, which describes its "first pass, not a clearance opinion" disclaimer as the plugin's loudest guardrail.